Before promising his father a little chore checklist on the family tablet's home screen, Tomasz wants to know whether the aging device can handle it. The feature he has in mind is custom home screen widgets in Claude for Android, which Claude builds when asked in a chat. They are in beta on the Pro, Max, and Ultra plans.

Tomasz has three things to check on the tablet. It must run Android 12 or later, it must have the latest version of the Claude app, and Android System WebView must be version 140 or later. If a widget shows "Update the Claude app" or "Update Android System WebView," the fix is to update that item in Google Play. When he asks for the checklist, he should use the newest Opus or Sonnet model, since those make the best widgets.